To let Claude work with an Outlook.com, Hotmail, Live, or MSN account, start in Claude on the web and go to Connectors. During setup, a dialog asks what kind of Microsoft account is being connected, and the user picks "Personal account" instead of "Work or school account". Per Anthropic's changelog, the connector to add for this is Microsoft 365.